**Q: I'm new to all this. Who are the role-based Claude certifications offered to, and how would my company get in if it isn't part of the program yet?**

Anthropic makes the role-based Claude certifications available to members of the Claude Partner Network. There were four once Anthropic added three new ones: Claude Certified Associate: Foundations, Claude Certified Developer: Foundations, and Claude Certified Architect: Professional joined Claude Certified Architect: Foundations.

If your company isn't a member, it can apply, because firms can apply to join the Claude Partner Network. Network members are the ones who can earn the certifications, and people who pass an exam receive a digital badge.